Hovering over a URL in a ski resort app's homemade request inspector brings up a short note about that call. The developer has just added an overnight job that rewrites trail and lodge descriptions in bulk with Claude, and he needs to know which path should carry the note about stored data.

The job uses the Message Batches API, which processes groups of Messages requests asynchronously. Its data-handling terms apply to this endpoint:

```
/v1/messages/batches
```

His note for that path has three parts. The endpoint is not eligible for zero data retention (ZDR). It is not HIPAA eligible. Request and response data is stored for up to 29 days after the batch is created, because asynchronous processing needs server-side storage. If the tooltip has room for a fourth line, it can say that `DELETE /v1/messages/batches/{batch_id}` removes a batch at any time after processing.